Sixty-four characters for the key and 200 for the value are the upper limits on a remembered fact in the reference agents of anthropics/commerce-agents. Each fact also needs one of three `MemoryCategory` values, and identifier-shaped values are refused by default by the `MemoryWriteFilter`. That filter can be extended with `memory_blocked_patterns` or replaced by a filter with `checks`, as handled in `MemoryRuntime.build`. Whether a fact comes from `save_memory` or from post-turn extraction, it goes through the same function in `commerce_common/memory.py`: `validate_fact`.